**Q: Is there a built-in command that clears out old session workspaces on self-hosted Claude Managed Agents with Docker Compose? What exactly does it remove?**

Yes, `cma-clean-workspaces`. It removes the volumes of sessions that are archived or past the idle limit, and their files are gone permanently. Prepare in three steps:

1. Copy the files that you need from finished sessions and from sessions past the idle limit.
2. Archive the finished sessions from your API client.
3. Export `COMPOSE_PROJECT_NAME` if the stack has a custom project name.

Then change to the directory that holds `docker-compose.yml` and run:

```bash
docker compose exec sandbox cma-clean-workspaces now
```

Use this while disk space is low. A disk that's already full needs the manual full-disk recovery instead.